qpdf's `--encrypt` option adds password protection with specific permissions in the pdf skill's REFERENCE.md in Anthropic's anthropics/skills repository. The example follows it with `user_pass`, `owner_pass` and `256`, then the permission flags `--print=none` and `--modify=none`, then `--` and the input and output files. A companion option, `--show-encryption`, checks the encryption status of the resulting `encrypted.pdf`.

```bash
qpdf --encrypt user_pass owner_pass 256 --print=none --modify=none -- input.pdf encrypted.pdf
qpdf --show-encryption encrypted.pdf
```